**Does the Market Researcher agent's competitive-analysis skill keep all of its output formats in SKILL.md, or are some of them stored somewhere else?**

Some are stored in a separate file. In Anthropic's GitHub repository anthropics/financial-services, the competitive-analysis skill of the Market Researcher agent plugin includes a reference file at `references/schemas.md`, titled "Schemas Reference". It describes its contents as additional table formats not shown in the skill's main SKILL.md. The file holds three templates: an M&A (mergers and acquisitions) transaction table, a scenario analysis table, and a slide structure. Its full path in the repository is `plugins/agent-plugins/market-researcher/skills/competitive-analysis/references/schemas.md`.